`params.UnmarshalJSON(b)` is the first of two calls that restore Anthropic Go SDK request parameters from raw JSON without loss. It fills the struct so that your code can read the fields. The second, `param.SetJSON(b, &params)` (SDK v1.20.0 or later), attaches the raw JSON. For `MessageNewParams`, the SDK then sends the attached JSON in place of the struct's body fields, even if you change one. The JSON can come from a database, middleware or a previous request. Values that are themselves unions skip the first call.

```go
var params anthropic.MessageNewParams
if err := params.UnmarshalJSON(b); err != nil {
	panic(err)
}
param.SetJSON(b, &params)
```